**Q: Is there any file a Claude skill can't go without, and what goes in it?**

Yes, SKILL.md. Every Claude skill needs this instruction file, which explains your process. It has two parts. At the top are the skill's name and what the skill does. Below that are clear instructions on how to do the task. If you create the skill through conversation with Claude, you don't have to lay the file out yourself. Describe your process, and Claude structures it into proper instructions and creates the SKILL.md file for you.